**I already parse `anthropic_access` events from the Compliance API Activity Feed. Do I need a second schema for `cmek_preserve`?**

One parser is enough. In Access Transparency, `anthropic_access` records a human view of your content by Anthropic personnel, and `cmek_preserve` records that content was preserved past standard retention. Both have identical fields, and the event type is the only difference between their shapes. Watch the meaning of `accessed_at`: on a preservation event it holds the time of preservation. This excerpt shows three fields of a preservation event:

```json
{
  "type": "cmek_preserve",
  "accessed_at": "2026-07-02T09:41:50.118764Z",
  "reason_code": "policy_violation_investigation"
}
```

Here the timestamp tells you when Anthropic preserved the content.